`// @ts-expect-error` and type casts are the two ways to read undocumented response properties in the Anthropic TypeScript SDK. Either apply the comment where you access the response object, or cast the object to the type you require. The values are available because the SDK neither validates the API's response nor strips extra properties from it. In this example, `message` is a response and `baz` is a placeholder name:

```typescript
// @ts-expect-error baz is not in the SDK's types
console.log(message.baz);
```